Anything that joins a session's history in self-hosted Claude Managed Agents spreads widely: it reaches the inference provider that answers model calls, the workers, the database and its backups, and every reader of the session. A secret can get there unintentionally, because the Managed Agents server does not always strip it from an answer such as a tool result. The secret in this case is an access token that an MCP server wrote into its answer.